**Slack Connect channels and Claude Tag**

Slack Connect channels are channels shared with another company, and Claude Tag is off in them by default. A mention there produces neither a reply nor a notice. An Owner or a Claude Tag admin can turn Claude on by changing **How should Claude work in channels with guests**, for a channel, a workspace, or all of Slack. If you need Claude in one of these channels, ask whoever runs your Claude plan to change that setting.